# Change request review: relocating an MCP server used by Claude Managed Agents

**Proposal.** Move the inventory MCP (Model Context Protocol) server from `https://tools.example.com/mcp` to a new path and update the agent's declaration:

```json
{
  "mcp_servers": [
    { "type": "url", "name": "inventory", "url": "https://tools.example.com/v2/mcp" }
  ],
  "tools": [
    { "type": "mcp_toolset", "mcp_server_name": "inventory" }
  ]
}
```

**Reviewer finding 1: the vault is missing from the plan.** The server is authenticated by an `mcp_oauth` credential in a vault, Anthropic's managed credential store. A vault credential (`mcp_oauth` or `static_bearer`) with a matching `mcp_server_url` is the only way to authenticate an MCP server. With a match, the token is injected on connection, and `mcp_oauth` tokens are auto-refreshed via the standard OAuth 2.0 `refresh_token` grant. The existing entry still names `/mcp`.

**Finding 2: normalization will not absorb this edit.** URLs are compared after lowercasing the scheme and host and removing default ports and trailing slashes. Paths, subdomains and non-default ports must still agree, and `/v2/mcp` differs from `/mcp`.

**Finding 3: the platform will not hold the connection back.** When no credential matches, Claude Managed Agents still attempts to connect, without authentication.

**Finding 4: the rollout check is too weak.** The plan counts a successfully created session as proof. Creation succeeds even when a credential is invalid for a declared server. That failure arrives as a `session.error` event describing the MCP auth problem, and authentication is retried when the session next moves from `session.status_idle` to `session.status_running`.

**Required before approval.** Provide a credential keyed to the new URL, and watch the event stream for `session.error` during rollout.